In a terminal-based math tutor, the reasoning and the answer run together on screen. The developer tried guessing where the answer begins by searching for phrases like "The solution is", which breaks often.

The event stream in the Claude API Python SDK marks the boundary directly. A `content_block_start` event signals that a new content block, one unit of the response, is beginning. Its `event.content_block.type` names the kind, such as `"thinking"` for reasoning or `"text"` for the reply.

```python
with client.messages.stream(
    model="claude-opus-5-6",
    max_tokens=64000,
    thinking={"type": "adaptive", "display": "summarized"},
    messages=[{"role": "user", "content": "Analyze this problem"}]
) as stream:
    for event in stream:
        if event.type == "content_block_start":
            if event.content_block.type == "thinking":
                print("\n[Thinking...]")
            elif event.content_block.type == "text":
                print("\n[Response:]")
```

Each header prints when its block opens. The block's content follows in `content_block_delta` events, which the tutor prints beneath the header.